**A teammate insists that whenever a Claude Code plugin doesn't activate on install, it sits there until you run `/reload-plugins` by hand. I don't remember ever doing that. Who's right?**

It depends on the version. Your teammate is describing Claude Code before v2.1.268. In those releases, an install that didn't activate during the install stayed pending until the user ran `/reload-plugins` manually.

From v2.1.268 on, when the `/plugin` install summary ends with `Run /reload-plugins to apply.`, the panel closes and Claude Code runs the reload itself, or queues it until the streaming response finishes. One case still needs action: if the reload would invalidate the prompt cache by changing MCP tools or the `LSP` tool, you run `/reload-plugins --force` or start a new session.